Short sessions load instantly in a fintech team's transcript viewer, but one enormous session from an engineer's laptop returns 400, and the developer has spent an hour rechecking parameters that are all valid. This is a special case in Claude Platform's Compliance API. The local session messages endpoint (local sessions run on users' machines) can return a 400 for a page of a very large session even when nothing is wrong with the parameters. It is identified by `error.details.error_code` being `transcript_page_read_limit_exceeded`, with a message saying that a page of the session's transcript is too large to read. The viewer must not resend the same request. Anthropic's error entry titled "Transcript page too large" gives the alternative. In Python, with `body` as the parsed error:

```python
details = body["error"].get("details") or {}
too_large = details.get("error_code") == "transcript_page_read_limit_exceeded"
```